Every Monday, the lab coordinators at a seed-breeding company paste the same long checklist into Slack so that Claude follows their trial-logging routine. The greenhouse crew does likewise with its own routine. A developer wants each group's way of working to be present whenever Claude starts in its channel.

A Claude Tag Bundle suits this. A Bundle gives Claude tools in whichever Slack channels and workspaces it's attached to, and it can load plugins into Claude's sessions. The plugins contribute components such as skills, hooks, and MCP servers. The developer adds the plugin holding the lab's workflow to a Bundle attached to the lab's channel, and does the same for the greenhouse. A Bundle's plugins can be managed from the company's own systems through the Claude Tag API, which is in beta and open only to Claude Enterprise organizations.